An analyst has left a logistics company, and his outdated route-cost artifact still opens for everyone there. The company's Claude Owner wants it out of circulation.

Artifacts shared with an organization stay shared after their creator leaves. On Team plans, they also stay on Explore. On Enterprise plans, they stay on Explore only if someone turned on "Show on Explore," an owner added them, or they're featured. An owner or Admin can remove them.

To stop sharing the artifact, an Owner or Primary Owner opens Organization settings > Artifacts, finds it by name under Published artifacts, and chooses "Stop sharing with [organization name]" or "Delete" from its menu. Legacy artifacts, which were made in a chat and show "Share & copy link" on Team and Enterprise plans, aren't listed there.